Reading the AI policy that Claude generated for a youth soccer league, volunteer coordinator Patrick finds it thorough but thin on the league's particular situation: most of the people doing the work are volunteers. He considers typing new paragraphs in himself.

Asking Claude to strengthen specific sections is the intended next step. A policy generated by Claude is a comprehensive foundation, and the people inside the organization are the ones who know its unique risks. After reviewing the draft, Patrick sends a targeted request:

```
Add more detail about volunteer use of AI tools
```

Other organizations use the same pattern for their own concerns, for example "Expand the section on handling images of minors" or "Include specific language about our advocacy work and AI-generated content." The revised policy should still go to legal counsel before board adoption.